Before approving a new tool for his team's laptops, an IT administrator at a game studio asks a practical question: when the developers add this feature-flag helper to Claude Code, does a separate connector come with it, and where does that piece run?

For the Unleash Feature Flags plugin, the marketplace listing answers both parts. The plugin is "backed by the bundled Unleash MCP server," so that server ships as part of the plugin. Under "What's included," the listing marks the MCP component as "Runs on your computer." The administrator can therefore note that the server will run on each developer's own machine, supporting the plugin's skills for creating flags, planning rollouts, cleaning up stale flags and migrating flags from GitLab.